**Q: I assumed the Zoom Video SDK for Windows has a single callback for "ask for help" from a breakout room, covering both the request and its outcome. Is that right?**

No, there are two. In `IZoomVideoSDKDelegate`, help requests from subsessions (breakout rooms) are split between the incoming request and the result. `onSubSessionUserHelpRequest` is called when a help request is received from a subsession, and it hands you an `ISubSessionUserHelpRequestHandler*`. The outcome comes separately through `onSubSessionUserHelpRequestResult`, which is called with a `ZoomVideoSDKUserHelpRequestResult` value. Your delegate class needs both overrides, even if their bodies are empty.

```cpp
void onSubSessionUserHelpRequest(ISubSessionUserHelpRequestHandler* pHandler) override {
    // help request received from a subsession
}

void onSubSessionUserHelpRequestResult(ZoomVideoSDKUserHelpRequestResult eResult) override {
    // help request result
}
```